**When is the Files API worth it for images?**

*I see three ways to give Claude an image and can't tell why I'd bother uploading first. What's the case for it?*

Choose the Files API in two situations: when an image will be used repeatedly, and when you want to avoid encoding overhead. You upload the image one time and get back a `file_id`, an identifier for that upload. Later messages cite the ID instead of resending base64 data:

```python
{"type": "image", "source": {"type": "file", "file_id": file_upload.id}}
```

A floor plan that users ask many separate questions about is a typical fit, since every request can point to the same upload.

Check your platform first. On Amazon Bedrock and Claude Models on Google Cloud (Google managed), a `file_id` is not available as an image source, and images must be sent as base64.